Hana, a platform administrator, assumed that leaving her runners at their defaults meant no outside rule could make auto mode more permissive in Claude Code sessions. That assumption is incomplete.

The Claude Code self-hosted runner (public beta, Team and Enterprise plans, v2.1.295 or later for this flag) uses `--server-auto-mode-lists` to pick which classifier rule lists from Anthropic's control plane apply:

- `no-allow`, the default, applies `environment` and `soft_deny` and withholds `allow`.
- `all` applies the three lists.
- `none` applies no list.

`soft_deny` entries block actions, and `allow` holds their exceptions. An `environment` entry can still make the classifier allow more, which is why the default leaves some loosening possible. To rule out every loosening from these lists, Hana uses:

```
claude self-hosted-runner --server-auto-mode-lists none
```

The cost is that `none` drops the `soft_deny` restrictions too. An invalid value stops the runner at startup.